**Structured outputs unavailable with Claude Fable or Claude Mythos under EFS ZDR**

*We added a customer-managed key to our EFS setup, and now structured outputs are off for Claude Mythos. Bug?*

That is expected behavior. Under Enterprise Frontier Safeguards zero data retention (EFS ZDR, currently in beta), a customer-managed key turns off structured outputs with Claude Fable and Claude Mythos models. The restriction is the combination of three conditions: EFS ZDR, a customer-managed key, and a model from one of those two families.

In general, structured outputs in the Claude Messages API (`/v1/messages`) are rated "Yes (qualified)" for ZDR, since only the JSON schema is cached, for up to 24 hours since last use.